**Q: Which Claude models hold on to earlier turns' thinking? I'm choosing one for a chat product where people type follow-ups constantly.**

On the Claude API, previous-turn thinking blocks are preserved by default on:

- Claude Opus 4.5 and later, including Claude Opus 5.6
- Claude Sonnet 4.6 and later
- Claude Haiku 5.5
- Claude Fable 5, 5.1 and 5.2
- Claude Mythos 5, 5.1 and 5.2, and Mythos Preview

With any of these and thinking enabled, a regular user message (one that isn't a tool result) leaves the messages cache valid, so typed follow-ups keep reading the cached history. Earlier Opus and Sonnet models and Haiku models through Haiku 4.5 strip those blocks instead. Switching thinking on or off between requests still invalidates the messages cache on every model.